Greenhouse sensors report one by one during a ten-minute calibration, and a horticulture app forwards each reading to Claude the moment it arrives. Two hundred sensors add up to a long chain of round trips.

The app sends these as progress updates under async tools on the Claude Messages API: extra `tool_result` blocks with the calibration call's `tool_use_id` and `"status": "running"`. Every update costs a request and a response from Claude, so forwarding readings singly multiplies both.

Buffer the readings instead. Collect what arrives between requests and send it as one block, with a line break between the outputs:

```json
{
  "type": "tool_result",
  "tool_use_id": "toolu_01",
  "content": "Job 8: still calibrating.\nSensor 41 ok\nSensor 42 drifting",
  "status": "running"
}
```

A message may hold only one result for each call, and a joined block takes the `status` of its newest output.